An administrator looking for Code Review's settings, or wanting to set up Anthropic's GitHub pull request agents on a Team or Enterprise plan, should open claude.ai/admin-settings/claude-ship. In the menus that address is Organization settings > Claude Ship, named for the set of agents that includes Code Review, PR Steward, and Claude Approvals. The settings for Code Review were moved there. Access needs either an Owner role or, on Enterprise, the Claude Ship Admin permission.